**Q: A customer wants their Claude Managed Agents to reach our MCP server. How do I safely start trusting their issuer?**

With workload authorization grants (beta JWTs identifying an agent and its organization), each customer has a customer issuer, an Anthropic URL that identifies their organization. You establish trust in it once per customer:

1. Obtain the issuer URL from the customer over a channel where you can confirm who they are.
2. Check that the URL begins with `https://identity.anthropic.com/issuers/`.
3. Save the full URL with the customer's account, or with their accounts if they have several.

Keep the entire URL, because each incoming grant's `iss` claim has to match a stored customer issuer exactly before you issue a token.